**The `docs:preview` rake task in anthropic-sdk-ruby**

`docs:preview` is the rake task that previews the documentation in anthropics/anthropic-sdk-ruby, the GitHub repository of the Anthropic SDK for Ruby. Under the heading "Documentation Preview", the repository's CONTRIBUTING.md tells contributors to run it through `bundle exec` and writes the command with `PORT=8808` in square brackets:

```bash
$ bundle exec rake docs:preview [PORT=8808]
```